A newly hired vice president of engineering finds three complaints waiting for her: developers ship slowly, roles on older systems stay vacant, and the list of security risks keeps growing. She must decide whether these are separate problems or symptoms of one.

Anthropic's Code Modernization Playbook treats them as sharing an origin. After naming three trends that block digital transformation (decreasing developer productivity, talent acquisition and retention, and rising technical debt and security risks), it identifies the root cause as legacy engineering practices. The guide says that across industries, decades-old architectural decisions continue to constrain digital transformation initiatives. It ties this root cause to lost documentation, departed designers and a culture of fear around touching systems that appear to work. By the playbook's reading, her three complaints lead back to how the old systems were built and kept.